**`/model` and the `s` key after an unavailable-model failure**

The `/model` command opens Claude Code's model picker, and pressing `s` on a highlighted entry switches the current session to that model. On Google Cloud's Agent Platform (formerly Vertex AI), this is the recovery step when a request fails because the session's model is unavailable. Choose an entry that is available in both your GCP project and your region.

```text
/model
```